To keep an evaluation from being swayed by the reasoning of the agent that did the work, Claude Managed Agents hands the check to a separate grader with a context window of its own. That grader compares the output with a rubric, written by the developer, that describes success. If the output falls short, it identifies the changes needed and the agent tries again. Anthropic's name for this rubric-and-grader feature is outcomes.